"No backfill" describes where the history in the Compliance API Activity Feed begins. Anthropic starts recording an organization's activities when the Compliance API is first enabled for it, and earlier activity is not added afterward. Each recorded activity is retained for 6 years. One category behaves differently: if the organization is enrolled in Access Transparency, those events are recorded even while the Compliance API is off, so the feed can contain some that predate enablement.